The silence reminder is a short turn-scoped system message (beta) that a harness appends after tool results when Claude Fable 5.2 has gone several tool-calling steps without giving the user anything to read. It asks the model to say briefly what it is doing and then carry on. Anthropic tested it on multi-turn coding tasks. There, the longest stretch without user-facing output dropped by roughly half, and neither token use nor elapsed time rose noticeably. The reminder requires a platform with mid-conversation system messages.